**`default` permission mode in Claude Code**

`default` is the Claude Code permission mode that prompts the user before most edits, shell commands, and network requests. A permission mode determines how Claude Code approves tool calls. On screen, this mode carries a different name: the CLI, the VS Code extension, the JetBrains extension, and the desktop app all label it Manual. Claude Code also accepts `manual` as an alias for `default`.